**Tracing a safety record back to its command**

To learn which command or MCP tool triggered a safety record in Claude Code v2.1.307 through v2.1.311, match its `tool_use_id` to a `tool_decision` event and read `tool_parameters` there, with `OTEL_LOG_TOOL_DETAILS=1` set. The join is needed because the attributes specific to `claude_code.safety_event` omit command text, host names, file paths, and MCP server and tool names. The whole record isn't free of paths, though: the standard OpenTelemetry attributes Claude Code adds to every event can include `workspace.host_paths` and the repository attributes. Versions from v2.1.312 don't send the event.